The developer of a museum collections assistant is sketching a filter that would guess which thinking blocks are notes for curators and which are Claude's reasoning, perhaps by length. No guessing is needed. On the Messages API, setting `thinking.display` to `"updates"` fills in the text of progress updates, the short notes that supported models such as `claude-fable-5-2` write between tool calls, and leaves the reasoning blocks empty. The rule for the interface is simple: a thinking block with text goes on the status line, and an empty one isn't displayed. The setting is in beta, so send `thinking-display-updates-2026-08-18` with each request. In Python:

```python
for block in response.content:
    if block.type == "thinking" and block.thinking:
        print(f"Update: {block.thinking}")
```